A front-end developer pastes a batch of screenshots into Claude Code to compare layouts. A few of them are enormous, and the API refuses the request because of their size. He hopes not to lose the other screenshots, and not to hit the same refusal on his next message.

Claude Code 2.1.333 improved recovery for exactly this case, under one condition: the API refuses images for their size and lists which ones. When that happens, Claude Code removes only the listed images, so the acceptable screenshots stay in the conversation. The removed images also stay removed on later turns, so they are not brought back with his follow-up questions. He can keep working with the remaining screenshots.